**Verification targets and incremental testing in Claude Code**

A verification target is something in your Claude Code prompt that Claude can check its work against: test cases, a pasted screenshot, or a definition of the expected output. With one available, Claude catches issues before you need to ask for fixes. Incremental testing is a companion habit in which you write one file, test it, and then continue, so problems surface early. Both help avoid wasted tokens on longer or more complex work.